**Which `.env` keys a Zoom UI Toolkit app must set**

Generating tokens for a Zoom UI Toolkit app involves two credentials: an identity for the Zoom Video SDK, and a secret that the server uses for token/signature generation. In Anthropic's knowledge-work-plugins repository on GitHub, the partner-built Zoom plugin's ui-toolkit skill gives each one a standard `.env` key and lists both as required. The identity goes in `ZOOM_VIDEO_SDK_KEY`, and the server-side secret goes in `ZOOM_VIDEO_SDK_SECRET`.